**Cheap classification calls used disabled thinking. What now?**

*To keep spend down on Claude Opus 5, our short classification requests send `thinking: {type: "disabled"}` and read `content[0].text`. What has to change for Claude Fable 5.2?*

Three things. Delete the `thinking: {type: "disabled"}` setting, because adaptive thinking is always on in Claude Fable 5.2 and that setting returns a 400 error at any effort level. Use a lower effort level, which controls how deeply the model thinks, to limit token spend. Next, revisit `max_tokens`, since it covers thinking plus response text. Finally, stop reading by position: `thinking` blocks come first, so pick blocks by `type`, as in this Python line:

```python
texts = [block.text for block in content if block.type == "text"]
```